**I've written API references for years and always include rate limits and pagination. I assume the Engineering plugin from Anthropic expects those too?**

It does. The `documentation` skill in Anthropic's Engineering plugin (repository anthropics/knowledge-work-plugins) names rate limits and pagination together as one of four items that API documentation should include. The other three are an endpoint reference with request/response examples, authentication and error codes, and SDK examples. By that outline, an API doc that only lists endpoints is incomplete: it still needs sample requests and responses, along with coverage of how callers authenticate and which error codes exist.